**Hundreds of documents, more than a roster can handle at once**

Picture a Claude Managed Agents (beta) agent asked to review hundreds of documents. Delegating to its roster of listed subagents would mean batches, since a session holds 25 child threads at a time. The same problem shows up when cross-checking a long list of sources or applying an identical step to item after item. A workflow run completes such work with no batching. Turn on dynamic workflows for jobs of this shape, and more generally for any agent that relies on other agents.